**I left `version` off my skill entries, figuring that would keep things frozen. Is that how Claude Managed Agents treats it?**

No. An omitted `version` defaults to `latest`, so leaving it blank doesn't pin anything. These two entries in an agent's `skills` array mean the same thing:

```json
{"type": "anthropic", "skill_id": "docx"}
```

```json
{"type": "anthropic", "skill_id": "docx", "version": "latest"}
```

To hold a skill steady, set `version` to the specific version you want in place of `latest`. The field is optional and applies to both kinds of attached skill in Claude Managed Agents (beta): Anthropic's pre-built skills, with `type` set to `anthropic`, and the custom skills that you upload, with `type` set to `custom`.